**Cleaning up an automation identity that is no longer needed**

Once a pipeline is retired, its service account in the Claude Console organization can be archived. An Admin API key won't do the job, so authenticate with `ant auth login --profile admin --scope org:admin` and build the Python client with `profile="admin"`. If the account was created only seconds before, a 404 (`anthropic.NotFoundError`) can occur and the call should be retried. In `anthropic>=1.1.0` the method is `service_accounts.archive`.

```python
import time
import anthropic

try:
    client.beta.organization.service_accounts.archive(service_account.id)
except anthropic.NotFoundError:
    time.sleep(5.0)
    client.beta.organization.service_accounts.archive(service_account.id)
```